**Must I reply to a denied custom tool call?**

*One of my Managed Agents custom tools uses the `auto` permission policy. If the server refuses a call, I assume I have to send an error result myself or the agent will hang waiting. Right?*

No result is needed from you. When `evaluated_permission` on the `agent.custom_tool_use` event shows that the call was denied, your client does not run the tool. The server closes the call with an error result of its own, and the agent continues. A `user.custom_tool_result` sent for that id has no effect, so a denial cannot be overridden by running the tool and returning its output. The policy is part of the custom tool's definition on the Claude API's `POST /v1/agents` endpoint, which is in beta and requires `managed-agents-2026-04-01` in the `anthropic-beta` header.